# From SEP-1627 to SEP-2484: how MCP conformance testing found its home

The Model Context Protocol (MCP) changes through numbered proposals called SEPs. SEP-2484, a Process SEP created on 2026-03-27 and now Final, superseded SEP-1627 (Conformance Testing). It accepted the MCP conformance repository as the canonical place for conformance tests and gave that repository a formal part in the SEP lifecycle.

Not everything in SEP-1627 survived. Its golden-trace approach was not carried forward. SEP-2484 relies on scenarios and checks instead, a model that gives up language-neutral fixtures in exchange for expressiveness at runtime. The protocol-debugger ideas in SEP-1627 were kept on record as valuable future work.

The pattern that SEP-2484 formalized, a scenario tagged with the SEP that it tests, already existed in the repository. Four scenarios were cited as examples:

| Scenario | SEP |
| - | - |
| `JsonSchema2020_12Scenario` | SEP-1613 |
| `ElicitationDefaultsScenario` | SEP-1034 |
| `ServerSSEPollingScenario` | SEP-1699 |
| `ElicitationEnumsScenario` | SEP-1330 |

The new rule looked forward only. SEPs that had reached `Final` before SEP-2484 took effect do not have to add conformance tests, although contributed tests are welcome.

SEP-2484 also set conditions for its own `Final` status. The repository needed the `sep-NNNN.yaml` traceability format with its schema, a scenario scaffolding tool, harness support for a draft spec-version tag as a negotiable protocol version, and a published `MAINTAINERS.md`, with the repository listed in MCP governance documentation. Those items were a one-time checklist for SEP-2484 and are not ongoing process requirements.

SEP-2484 is preserved as a record of the accepted design, and the current MCP specification and its changelog hold the authoritative requirements.